`agent_with_overrides` is a form of the `agent` field on a Claude Managed Agents session. It lets a session override the model, the system prompt or the tools that are set on the agent, and the override applies to that session only. The session still needs an agent that already exists. In the Anthropic Go SDK that agent is created with `Beta.Agents.New()`, where `Model`, `System` and `Tools` are defined in the first place.